**Is there an organization-wide switch for Claude Code artifacts calling connectors? Who controls it?**

There is. The **Enable artifact connectors** toggle in admin settings governs whether Claude Code artifacts, the live pages published to claude.ai, can call MCP connectors across your organization. An Owner controls it.

With the toggle off, a connector-backed page still renders, but its live sections stay empty for viewers in the organization. That makes the toggle one of the things to check when a colleague has connected the right connector and approved the permission ask yet still sees no data; an Owner is the person to ask.

Connector calls from artifacts also require Claude Code v2.1.209 or later and a Pro, Max, Ultra, Team, or Enterprise plan.